On Monday morning Lena opens a Claude Code cloud session that she had left repeating a check on a slow data migration. Nothing has happened for hours, and Claude left no remark about it. She remembers a fix for this and wonders why it did not help.

She had used `/loop`, which leaves a pending wakeup for the session. A container restart can lose a pending `/loop` wakeup or scheduled task. Claude Code 2.1.290 (October 5, 2026) carried a fix for cloud sessions staying asleep after such a loss, but Claude Code 2.1.293 (October 7, 2026) reverted it. After the revert, Claude was no longer told about the lost wakeup or task, and the session stayed asleep. On 2.1.293, Lena should not count on the session recovering alone after a restart, so she checks on it herself.